A user who cannot decide which work to delegate has a simple option: ask Claude to name the tasks they perform most frequently and suggest candidates. This works because Claude has memory and is able to search earlier conversations. Anthropic growth marketing lead Austin Lau offered the tip in June 2026 as a way to find a first set of tasks for Claude Cowork.